Nobody on the three-person team behind a parking-reservation app wants to maintain a program just to administer machine access to Claude. They prefer shell commands, both at a laptop and in CI.

The `ant` CLI covers Workload Identity Federation (WIF) management in the Claude Admin API with three command groups:

```
ant organization:service-accounts
ant organization:federation:issuers
ant organization:federation:rules
```

They handle non-human identities, registered OIDC providers, and the rules binding the two. Like the SDK, the CLI sends the access token found in `ANTHROPIC_AUTH_TOKEN`, which needs the `org:admin` scope. In an automated workload, the CLI performs the federation exchange itself, trading the workload's identity token for an access token.

A CI job that runs more than one `ant` command should use a federation profile, which caches the access token. With flags or variables every command exchanges again, and by default Anthropic accepts a token with a `jti` claim, as GitHub Actions tokens have, only once.